A literacy specialist reviewing AI-drafted reading lessons is less worried about what is missing than about what slipped in. She wants a scoring tool that flags teaching practices that should be taken out.

The English language arts (ELA) rubrics in the evals of Anthropic's k12-teacher-skills repository do this. According to the evals README, ELA rubrics are grounded in the science of reading and look for any unsupported practices that should be removed from lessons. This belongs to the Pedagogy bucket's commitment to discipline-specific instructional models, under which the rubrics branch by subject.

To score a lesson plan, she applies `shared.csv` first and then `ela.csv`, both in `k12-lesson-plan-creation/rubrics/`. A 7th grade ELA lesson, for example, is scored against that pair. Criteria with an entry in the `Conditional` column, such as `ELA-Gr8+`, apply only when the condition is met and are otherwise skipped, not failed.